Each customer question usually touches a fraction of what a Claude support chatbot could be told. A system that looks up the relevant part at query time scales better and responds more readily than one that sends all possible context with each prompt. To make that lookup possible, the information is first turned into vector representations. Embedding models perform this step, and Voyage AI by MongoDB is one provider of them.